**Q: I've triggered the agent in the riv2025-long-horizon-coding-agent-demo and now I'm staring at nothing. Where can I see what it's doing?**

The CLAUDE.md of this archived demo repository gives four places to look. On GitHub, you can list the "Agent Builder" workflow runs, read the issue's comments, and check commits on the `agent-runtime` branch:

```bash
gh run list --repo KBB99/riv2025-long-horizon-coding-agent-demo --workflow "Agent Builder" --limit 3
gh api repos/KBB99/riv2025-long-horizon-coding-agent-demo/issues/ISSUE_NUM/comments --jq '.[].body[:200]'
gh api "repos/KBB99/riv2025-long-horizon-coding-agent-demo/commits?sha=agent-runtime&per_page=5"
```

The fourth is CloudWatch. Run `aws logs filter-log-events` against the log group `/aws/bedrock-agentcore/runtimes/<runtime ID>`, which was `/aws/bedrock-agentcore/runtimes/claude_code_reinvent-1eBYMO7kHw` in the recorded configuration. The agent subprocess output is visible there via OTEL, in events whose message contains `agent.entrypoint`.